**`dev_overrides` for a local build of the Anthropic Terraform provider**

`dev_overrides` is the block that points Terraform straight at a checkout of anthropics/terraform-provider-anthropic. A developer first builds the provider binary:

```sh
$ scripts/build-provider
```

Next, they edit or create `~/.terraformrc` so that it looks something like this:

```hcl
  provider_installation {
    dev_overrides {
      "anthropics/anthropic" = "/local/path/to/this/repo"
    }
    direct {}
  }
```

The value mapped to `"anthropics/anthropic"` is the local path of the repository checkout, and `direct {}` sits beside `dev_overrides` inside `provider_installation`.